**We'd love to make "Sign in with Claude" our only login. We can just clean up accounts when Anthropic tells us someone deleted theirs, right?**

That notice never comes. Anthropic doesn't tell your app when a user deletes their Claude account. The person simply loses the ability to sign in with Claude, and what happens to their account in your product is your decision.

Deletion isn't the only way to lose access. Some people in Claude Enterprise organizations are unable to sign in with Claude, including people who originally signed up for your product that way. For that reason, every account in an app that uses Sign in with Claude, currently a beta service, should have a second way to log in.